Licensing terms for the server that you install and operate in self-hosted Claude Managed Agents are found at https://www.anthropic.com/legal/self-hosted-managed-agents-license. In this option, you run and secure a server, its database, and your sandboxes in a cloud account or an on-premise data center, and the server software comes under its own license. The document at that address is the Software License Agreement: Claude Managed Agents Server.